**Briefing: how Claude Code is told to explain things in StockPilot, and where the evidence is**

The `.claude/CLAUDE.md` file of StockPilot, the Code with Claude 2026 workshop on decomposing an inventory agent, singles out explanation as the place where Claude Code adds the most value, and tells it to be generous. It lists the methods: go through transcripts line by line, count tool calls by name, compute token costs, set a section of the before agent's prompt beside the matching skill file, and link the specific failure to the general principle. When a change is being explained, it is mapped to one of four named principles, which are compute-over-context, typed-contract, policy-as-skill and scope.

Lessons are supposed to rest on something the learner can see. Claude Code is to count tool calls in the real transcript before calling anything slow. It is to quote the JSON contract that fixes the handoff from the `forecasting` skill's `SKILL.md` before enabling that skill. Before the `list_low_stock` tool is deleted, it is to run the tool and display the 400 rows it returns.

The raw material has fixed locations. Transcripts are stored at `evals/reports/<timestamp>/<agent>.json`, and baseline numbers for slow tasks are in `evals/baseline_starter.json`. The 5 skills are found at `.claude/skills/*/SKILL.md`. The 12 legacy tools exist in two places: `agents/sandbox_tools.py`, which is uploaded as `tools.py`, and `agents/before/tools.py`, the copy used by the locally run before agent. Helpers for Claude Managed Agents are in `agents/cma.py`.